**Q: A colleague told me it's intentional that the ai-governance-legal `/ai-inventory` skill won't auto-generate obligations, partly because the EU AI Act isn't fully phased in. True?**

Your colleague is right. The skill calls the choice deliberate and gives three reasons. First, article mapping is complex and the AI Act is phasing in through 2027. Second, in the skill's words, "Confident-and-wrong on a compliance obligation ends up in a board memo." Third, the inventory is a registry for the lawyer, and the lawyer owns the obligation analysis. The inventory therefore records each system's role and risk tier with the basis for each, and the skill tells Claude to analyze obligations in conversation, tagged `[verify]`.